# How to Load Project Context at Session Start in a Claude Code Plugin

These steps follow the Context Loading pattern from "Common Hook Patterns", a reference in the hook-development skill of the plugin-dev plugin in anthropics/claude-plugins-official. The pattern detects and configures project-specific settings automatically when a session begins.

**Step 1: Pick the event.** A hook configuration is JSON whose keys are event names, for instance PreToolUse, PostToolUse, Stop, SessionStart or Notification. Context loading belongs under SessionStart.

**Step 2: Add an entry.** The event's value is an array, and every entry in it holds a "matcher" and a "hooks" array. This pattern uses the matcher "*".

**Step 3: Choose the hook type.** A hook is either "type": "prompt" with a "prompt" string or "type": "command" with a "command" string. Because this one runs a script, it is a command hook:

```json
{
  "SessionStart": [
    {
      "matcher": "*",
      "hooks": [
        {
          "type": "command",
          "command": "bash ${CLAUDE_PLUGIN_ROOT}/scripts/load-context.sh"
        }
      ]
    }
  ]
}
```

**Step 4: Write the script.** The example load-context.sh first changes into the project directory and exits with status 1 if that fails. It then looks for package.json and, only when that file is absent, for Cargo.toml. A match appends an export line for PROJECT_TYPE, with the value nodejs or rust, to the file named by `$CLAUDE_ENV_FILE`:

```bash
#!/bin/bash
cd "$CLAUDE_PROJECT_DIR" || exit 1

# Detect project type
if [ -f "package.json" ]; then
  echo "📦 Node.js project detected"
  echo "export PROJECT_TYPE=nodejs" >> "$CLAUDE_ENV_FILE"
elif [ -f "Cargo.toml" ]; then
  echo "🦀 Rust project detected"
  echo "export PROJECT_TYPE=rust" >> "$CLAUDE_ENV_FILE"
fi
```